Step six of a bicycle repair guide stops at "then tighten the", and the cyclist reading it gets no hint that more was meant to follow. The app shows instructions from Claude Opus 5.6 as they are generated, and the connection dropped partway.

An interrupted Claude API stream can leave an application holding incomplete content, so the code that consumes it should handle partial responses. In the Python SDK, a lost connection shows up as `anthropic.APIConnectionError`. This app catches it and labels the text already on screen as unfinished:

```python
try:
    with client.messages.stream(
        model="claude-opus-5-6",
        max_tokens=64000,
        messages=[{"role": "user", "content": "How do I adjust rim brakes?"}]
    ) as stream:
        for text in stream.text_stream:
            print(text, end="", flush=True)
        final_message = stream.get_final_message()
except anthropic.APIConnectionError:
    print("\n[Guide incomplete. Connection lost. Please retry.]")
```

Only a guide that reaches `final_message` gets saved as finished.